Reading an exported Claude conversation, Owen knows a tool produced a chart image and a spreadsheet, yet the tool's output shows only words. He also wants to match each output to the call that caused it and spot failures.

In the Claude Compliance API, Get chat messages (`GET /v1/compliance/apps/chats/{claude_chat_id}/messages`) returns tool output as `tool_result` blocks. The `tool_use_id` field, which can be null, holds the ID of the `tool_use` block (the assistant's tool invocation) that the result responds to. `is_error` is true when the tool reported an error.

The block's `content` carries only text items. Generated files appear in the message's `generated_files` list instead, so Owen looks there for the spreadsheet. Other non-text item types, including images and links, are omitted.